**Quickest check that Claude Code is really hitting Claude Platform on AWS?**

*Something's off with my setup. Before I dig through env vars and IAM roles, what's step one?*

Run `/status` inside Claude Code. It's the fastest way to establish whether Claude Code is pointed at Claude Platform on AWS in the first place.

The command reports the provider that Claude Code resolved, along with any of these that you configured explicitly: the workspace ID, the region, the base URL override, and the auth-skip setting (`CLAUDE_CODE_SKIP_ANTHROPIC_AWS_AUTH`, used when a gateway signs requests for you). With correct routing, the `API provider` line reads `Claude Platform on AWS`. If it names something else, check that `CLAUDE_CODE_USE_ANTHROPIC_AWS` is `1` and that `CLAUDE_CODE_USE_BEDROCK` and `CLAUDE_CODE_USE_FOUNDRY` are unset.